A hobbyist deploys a research agent on Modal, receives a public address, and realizes nothing stands between strangers and the server. This is Tier 2 of the hosting example in Anthropic's claude-cookbooks repository (`claude_agent_sdk/hosting/`), where Modal hands out a public tunnel and there is no gateway. The README's instruction for a deployment with no gateway is to set the optional environment variable `AGENT_AUTH_TOKEN`. When it is set, requests to `/sessions/*` require this header, while `/health` stays open:

```
Authorization: Bearer <token>
```

The README calls the token "the minimal stand-in, not a replacement" for a gateway. A gateway authenticates callers and forwards only the session_ids that belong to each caller, whereas `AGENT_AUTH_TOKEN` does not scope session_ids to callers.